**The `x-mcp-header` annotation (SEP-2243)**

`x-mcp-header` is an annotation that an MCP tool can place on one of its arguments, introduced by SEP-2243. It asks a Streamable HTTP client to mirror the argument's value into an `Mcp-Param-*` request header. When the annotation is valid, the MCP Inspector's **Tools** tab adds a section titled "Mirrored request headers (SEP-2243)" to the tool's detail panel. The section lists the mapping from argument to header:

```text
city -> Mcp-Param-City
```